A database migration agent built on Claude runs through many tool calls per job, and its developer wants it to pace its token use over the whole run. His current workaround counts tokens in application code and pastes "please wrap up" into the conversation near the end. Task budgets on Claude Platform address this need. A task budget gives Claude a token budget for the full agentic loop, which helps the model regulate itself on long agentic tasks. The budget is advisory, so it serves as guidance for Claude's own pacing. It covers different ground from the effort parameter, set with `output_config.effort` in the Messages API, which controls how much work Claude puts into a response. The developer's concern is the total across the loop, which is what a task budget describes.